**Shop owners writing their own bots**

An e-commerce tools company launches a no-code canvas. A shop owner opens a blank box, types directions such as "follow up on abandoned carts in a friendly tone," and saves a bot that runs on Claude. Another owner writes something entirely different. The company supplied the canvas but authored none of those directions.

Under Claude Platform's split between promptable and non-promptable offerings, the deciding matter is what end customers can do. This product is an agent or app builder, a typical promptable offering: end customers write instructions for agents of their own, and they get back whatever those agents produce. The shop owners are the end customers, the text in the box is their instructions, and the output depends on what each owner wrote. The company therefore classifies the canvas as promptable.